A tester at a recruiting software company files a bug against the firm's Zoom App. She saved interview preferences in the main Zoom client in the morning, the app sent them off immediately, and in the afternoon's meeting the in-meeting panel showed none of them.

The behavior matches a warning in the Zoom plugin's zoom-apps-sdk skill in Anthropic's knowledge-work-plugins repository. The Zoom Apps SDK has no queue for messages between a Zoom App's instances. If one instance isn't running, messages sent with `postMessage()` are lost. In the morning no meeting instance existed to receive them.

The plugin's pre-meeting settings pattern reverses the direction, so that the meeting instance asks for the data when the other instance connects:

```javascript
zoomSdk.addEventListener('onConnect', async () => {
  await zoomSdk.postMessage({
    payload: JSON.stringify({ type: 'request-settings' })
  });
});
```

The main client instance has to be running to answer.